Amara's retail support agent can issue refunds and send emails. She wants it tested, but not by refunding real orders.

Before writing any eval task or runner, the Baseline step of Anthropic's single-agent-loop-kit tells Claude to say what is missing, ask for two things in one message, and wait. The first is a way to run the system on a test request without touching production: the entry point, plus test accounts, a sandbox or stand-ins for anything that reads or writes real customer data. If the repo already has these, Claude names them and asks whether they are safe to use. The second is ten to twenty real transcripts, tickets or logged requests, or else the most common requests for each subagent.

The answers go under "Evals" in `PLAN.md`, including what makes the entry point safe and who said so, because a later session needs them.